**Q: I've always used "Ask before acting" in Claude in Chrome, and now I can't find it in the menu. Was it removed?**

It was renamed. The permission mode formerly called "Ask before acting" is now "Manually approve," or Manual for short. In this mode Claude pauses and asks for approval before each action, and you review each request and choose Allow or Deny.

The details depend on which side panel you have. In the classic side panel, Claude drafts a plan from your prompt, and you approve that plan before work starts. In the Cowork side panel there is no plan to approve; Claude begins the task and asks before each action. You'll find Manual in the drop-down menu on the chat input, in either the extension side panel or Claude Desktop.